**Q: API key setup in a Claude Cookbooks notebook: a `.env` file and a client with no key argument is the expected way, yes?**

Yes. The cookbook-audit style guide in anthropics/claude-cookbooks prefers `dotenv`. The key goes in a `.env` file as `ANTHROPIC_API_KEY=your_key_here`, the notebook calls `load_dotenv()`, and the client is created without arguments:

```python
import anthropic
from dotenv import load_dotenv

load_dotenv()

client = anthropic.Anthropic()
```

The guide marks this approach as teaching good habits. It says that assigning the key in code, as in `os.environ["ANTHROPIC_API_KEY"] = "YOUR_ANTHROPIC_API_KEY"`, teaches bad habits. It also labels passing `api_key=os.getenv('ANTHROPIC_API_KEY')` to the client as redundant.